The end of the quarter is close, and Priscilla, an account manager at a company that handles security for other businesses, has review meetings to prepare. She has to work out which clients deserve a call first, whether the same problems keep returning, and what to put in writing for each one.

According to its listing in the Claude marketplace, the Guardz plugin for Claude helps with this work. The listing says users can identify which clients need attention and spot recurring security risks. It also names three kinds of documents that users can draft: client updates, incident recaps and quarterly business reviews. These drafts use live Guardz findings, since the plugin brings clients' Guardz security data into Claude. Priscilla could use it to pick out the clients needing attention, note the risks that recur, and draft each quarterly business review from those findings.